**Passing a `MerchantAgentConfig` to `build_server`**

`MerchantAgentConfig` is the configuration object that `build_server` accepts in merchant-mcp-server, the MCP server for the hosted merchant agent in Anthropic's anthropics/commerce-agents repository. The server uses a passed config exactly as given. Its guardrail limits matter at apply time, because applying a change re-checks them. For that reason they should be the same limits under which the backend stages changes.